Anthropic's text watermark applied to text generated by Claude Mythos 5, Claude Opus 4.7, and Claude Sonnet 4.6, the November 3, 2026 release notes reported, on the platforms listed in the article "How Claude marks AI-generated content". One of the three models had an exception. On Claude Sonnet 4.6, a request that set `temperature`, `top_p`, or `top_k` to a non-default value might produce text that did not carry the watermark.